A registered CA certificate gives Anthropic something to check your proxy against: inner TLS to the proxy of an MCP tunnel is verified against the CA certificates on that tunnel. You manage them under **Certificates** on the tunnel's detail page in the Claude Console, which takes the admin role. Once a certificate is added, the list displays its fingerprint and expiry, and the slot count in the **Certificates** header goes up by one. MCP tunnels on Claude Platform are in research preview.